A Claude Code user on a Claude Enterprise plan may find the `model` key gone from their user settings after an interactive launch. This one-time clearing can happen on the first such launch after an admin picks a new default with override off, so that the new choice takes effect. Sessions already running are unaffected until relaunch, because Claude Code (v2.1.196 or later) checks the organization default model only once, at startup.